**`output_config={"effort": EFFORT}` on subagent requests**

`output_config={"effort": EFFORT}` appears on each subagent request in Anthropic's Python orchestration mode example for the Claude API, so subagents inherit the main loop's effort level. The example defines `EFFORT = "xhigh"` and `MODEL = "claude-opus-5-6"`; effort set at the top level of a request needs no beta header. Requests are streamed with `max_tokens=64000`, and the complete response is collected afterward.

```python
with client.messages.stream(
    model=model,
    max_tokens=64000,
    system=subagent_system,
    output_config={"effort": EFFORT},
    tools=[BASH_TOOL, REPORT_TOOL],
    messages=messages,
    timeout=REQUEST_TIMEOUT_SECONDS,
) as stream:
    response = stream.get_final_message()
```